**`deployments` and `deployment_runs` methods**

`client.beta.deployments` controls deployments in Claude Managed Agents (beta), with six methods in Python and TypeScript: `create`, `update`, `pause`, `unpause`, `archive` and `run`. The runs of a deployment are read from a separate resource, `deployment_runs`, through `list` and `retrieve`. TypeScript spells that second resource `deploymentRuns`.

```
Python / TypeScript
client.beta.deployments.create / update / pause / unpause / archive / run

Python
client.beta.deployment_runs.list / retrieve

TypeScript
client.beta.deploymentRuns.list / retrieve
```